The Arfiti plugin for Claude includes three agents. balance-sheet-analyzer extracts structured account lines from a balance sheet or trial balance document, maps them to the entity's chart of accounts and detects what additional data is needed. payroll-specialist researches, from official sources, a country's payroll taxes and contributions, their brackets and ceilings, the authorities an employer pays, and statutory per-diem and mileage limits. tax-researcher uses official sources to research a country's indirect taxes (VAT/GST/sales tax), tax authorities and jurisdictions, filing forms and calendars, and withholding tax on payments.